After creating a staging copy of its floor-plan agent's setup, a trade-show organizer tries reusing production's worker token for it. That won't serve the new queue. In Claude Managed Agents, a self-hosted environment (one whose tools run on your infrastructure) has its own work queue, and an environment key covers the queue of exactly one environment.

To fix it, open the staging environment's page in the Console, choose "Generate environment key", and supply the resulting `sk-ant-oat01-...` value to the staging worker as `ANTHROPIC_ENVIRONMENT_KEY`. Keep both keys in a secrets manager. If either is exposed, rotate it, because Anthropic has no fast way to revoke a leaked key.

Console-generated environment keys don't work on Claude Platform on AWS, where workers use AWS IAM (SigV4) or an AWS-Console-generated API key. They also don't work on Claude Models on Google Cloud (Anthropic managed), where workers use Google Cloud credentials.